An existing ZDR (zero data retention) arrangement held elsewhere offers no protection for calls to Claude made through Microsoft Foundry. The data retention settings of a Claude Console organization, whatever kind of ZDR they include, don't apply to Foundry calls. ZDR on one Azure subscription likewise doesn't carry over to a different subscription. On Foundry, legacy zero data retention (Legacy ZDR) is off unless Anthropic has enabled it for the specific Azure subscription in use.